**I just edited one of my Hookify rules in the middle of a session. My guess is I can keep working without restarting Claude. Is that correct?**

Yes, you can keep going. Hookify, the Claude marketplace plugin that defines behavioral guardrails as markdown files with YAML frontmatter, applies changes immediately, and no restart of Claude is needed. Once you have changed a rule, the new version is the one in effect. To check where things stand after an edit, run `/hookify:list`, the plugin's command for showing the active rules. For switching rules on or off interactively, the plugin provides `/hookify:configure`.